**Two containers, one network namespace**

cloudflared and the proxy run as separate containers in a Claude Platform MCP tunnel deployment (research preview), yet cloudflared forwards to `http://localhost:8080` and not to a service name. That address works because cloudflared is placed inside the network namespace of `mcp-proxy`, which listens on `:8080`. When adapting `docker-compose.yaml`, keep the line on the `cloudflared` service that creates this sharing:

```yaml
network_mode: "service:mcp-proxy"
```